**Q: I corrected the email in our PingFederate attribute contract for Claude. The SCIM connector picks that up automatically, right?**

It doesn't. The SP connection and the outbound SCIM provisioning channel must each be updated independently. On a Claude Enterprise plan or Console organization with SCIM provisioning, open the SP Connection for Claude, go to Attribute Contract Fulfillment, and source `email` from the same LDAP or data store attribute that the outbound SCIM channel uses. If you have a custom IdP adapter, its contract must include the canonical email attribute, correctly mapped through to the SP connection. Then update SCIM provisioning to use that same source attribute. Finish with a full sync in the outbound provisioning channel, since an incremental sync leaves existing records unchanged.